**Worked example: a vocabulary worksheet with Crossword Puzzle Maker**

A teacher has finished a vocabulary unit and wants a printed crossword for the class. The teacher has added Crossword Puzzle Maker, Pagespool's plugin from the Claude marketplace.

1. **Check that the job fits.** The plugin's crossword-puzzle-maker component is described as being for cases where someone wants a crossword puzzle to print. A vocabulary unit is one of the inputs it names, alongside a list of words, a topic and facts about a person. A worksheet for a class is one of its stated examples.

2. **Make the request.** The teacher asks Claude for a crossword and supplies the words from the unit.

3. **Receive the sheet.** The output is a printable sheet with the grid and the clues. The answers sit on the last page.

4. **Print and hand out.** Because the answers come last, the teacher can keep that final page back as the key.

The same steps carry over to the other uses Pagespool claims for the plugin. Its listing says the plugin works for lessons, birthdays and languages the user is learning. For a birthday, the input would be facts about the person; for language practice, words from the language being studied.

Besides crossword-puzzle-maker, the plugin includes one other component, "Pagespool for genxword", which connects to api.pagespool.com.